**What `project_ids[]` returns beyond conversations and threads**

On the Claude Compliance API's remote session list for Claude Enterprise, `project_ids[]` (new projects experience only) returns scheduled task runs that take place in the project conversation or a thread. It can also return runs of the project's scheduled tasks that have their own session, if they started on or after November 24, 2026, and it returns most sessions moved in from a classic project. Those last two groups retain their own `product_surface`, such as `cowork_remote`, or `null` for a Claude Code scheduled task run.